# Code review: a support check for mid-conversation system messages

This Python helper decides whether a chat backend may append a `role: "system"` entry partway through `messages`, the Claude Messages API feature called mid-conversation system messages. The first draft treated every platform alike:

```python
def can_send_system_message(platform, model):
    return model in ALL_SUPPORTED_MODELS
```

**Comment 1: one set is not enough.** Claude Fable 5.2 passes on Claude Platform on AWS but must fail on Microsoft Foundry (hosted on Azure), where six models qualify.

**Comment 2: the AWS options disagree about Mythos.** Claude Platform on AWS supports the feature on no Claude Mythos model. Amazon Bedrock (bedrock-runtime) supports it on Claude Mythos 5.2 and Claude Mythos 5.1, but not on Claude Mythos 5.

**Comment 3: the operation matters.** With bedrock-runtime, only InvokeModel carries these messages, and Converse does not.

The revision uses display names as the application's own keys:

```python
FOUNDRY_AZURE = {
    "Claude Opus 5.5", "Claude Opus 5", "Claude Opus 4.8",
    "Claude Sonnet 5.6", "Claude Sonnet 5.5", "Claude Haiku 5.5",
}
PLATFORM_ON_AWS = FOUNDRY_AZURE | {
    "Claude Fable 5.2", "Claude Fable 5.1", "Claude Fable 5",
    "Claude Opus 5.6",
}
BEDROCK_RUNTIME = PLATFORM_ON_AWS | {
    "Claude Mythos 5.2", "Claude Mythos 5.1",
}
SUPPORT = {
    "foundry-azure": FOUNDRY_AZURE,
    "platform-on-aws": PLATFORM_ON_AWS,
    "bedrock-runtime": BEDROCK_RUNTIME,
}

def can_send_system_message(platform, model, operation=None):
    if platform == "bedrock-runtime" and operation != "InvokeModel":
        return False
    return model in SUPPORT[platform]
```

The sets hold six, ten and twelve models. When the function returns `False`, the caller should put the instruction in the top-level `system` field, accepting that an edit there invalidates the prompt cache for everything after it, or move to a supported combination.